**External key configs in the Claude API and what can change in them**

An external key in the Claude API is a CMEK (customer-managed encryption key) config that belongs to the caller's organization. Its scope is the organization: the config lives at that level, and individual workspaces attach to it. That relationship decides which parts of the config stay editable over time.

Edits go through Update External Key, one of the Claude API's beta organization endpoints:

```
POST /v1/organizations/external_keys/{external_key_id}
```

The update is partial. A request carries only the fields that should change, and every field missing from the body keeps its current value.

Three rules govern the editable fields:

1. `display_name`, the human-friendly label, can be edited at any time.
2. `geo` (the data residency geo) and `provider_config` (the KMS provider identity and auth coordinates) cannot be changed once any workspace references the config. A single referencing workspace is enough to lock them.
3. For a Google Cloud key, the provider and `key_name` cannot be changed at all. This restriction applies whether or not a workspace references the config.

The lock on provider fields follows from what the config is used for. Data that has already been encrypted needs the config in order to be decrypted, so after a workspace references the config, its provider fields become effectively immutable.

Consider an organization with two configs, one referenced by a workspace and one that nothing references yet. Both can be renamed. The workspace lock covers `geo` and `provider_config` on the first config only. If the second config describes a Google Cloud key, its provider and `key_name` are fixed anyway.